An instructor is writing setup notes for a workshop where students bring Mac and Windows laptops. She wants to list everything they must install before they can confine command-line programs.

With Anthropic Sandbox Runtime (srt), neither platform needs additional dependencies beyond the npm package:

```bash
npm install -g @anthropic-ai/sandbox-runtime
```

macOS uses the system's `sandbox-exec`. On Windows, where support is alpha, the `srt-win.exe` helper comes bundled in the package for both x64 and arm64. Windows students do have one extra task: a one-time `windows-install` step that requires elevation, so they need to approve a UAC prompt.

```powershell
npx @anthropic-ai/sandbox-runtime windows-install
```

Linux is the platform with separate packages to install, namely `bubblewrap`, `socat` and `ripgrep`.